CI for a commerce agent can check evals without calling any API by re-scoring outcomes that were recorded earlier. The commerce-builder Claude Code command `/author-commerce-evals` builds this as replay and baseline, with three safeguards. Baseline entries pair a case with a scorer (for example `never_calls:checkout` or `rubric`), so when a case already in the baseline fails some other scorer, that failure counts as new. Each dataset has a pass floor, which exposes a recording that was cut short. Datasets still lacking recordings show as pending and are skipped rather than counted as passing.